**Q: I asked for an artifact from the Claude mobile app via Remote Control. Back at my desk, there was no browser tab on the computer running Claude Code. Did the publish fail?**

A missing tab is expected in that situation and doesn't signal a failure. Normally the browser opens after the first publish of an artifact, the live page Claude Code puts on claude.ai. When the prompt arrives through Remote Control, whether from claude.ai, Claude Desktop, or the Claude mobile app, no tab opens on the machine that runs the session. The browser opens on that machine the next time Claude publishes the artifact from a prompt you type at the terminal.